**Q: We'd like our company's staff to see an organization banner in Claude Desktop. Is there an admin setting for that, and how new does the app need to be?**

There is. Claude Desktop v1.7196.0, released on 2026-05-12, added the managed configuration key `banner`, which sets the organization banner. Its type is `object`, so it takes a structured value and not a plain string or a true/false switch. `banner` is the MDM key name, meaning the name that an administrator uses when deploying managed settings through a plist or the registry. It was the only key added in that release. Since `banner` first shipped in v1.7196.0, check that the installs you manage run that version or a later one.